An unfamiliar, half-filled set of agent notes has appeared in the workspace of a wedding-planning assistant, and the developer can't tell whether it is a bug or safe to remove. It dates from last week, when she stopped a memory reorganization partway through.

That job was a dream, which Claude Managed Agents offers in research preview: it reads a memory store and session transcripts, then writes to a separate output store. A dream that ends as `canceled` or `failed` leaves this output store in place, holding whatever had been written when the run stopped. The contents are partial, and they stay available so that she can look at what the pipeline produced.

If the partial result is worth studying, she can read it first. If it isn't needed, she cleans it up herself through the Memory Stores API.